**Tracing a transcript entry back to its API exchange**

Linking a Claude Code transcript message to the bodies behind it takes two identifiers: one for the response's final transcript entry and one shared with the request that the response answers. From Claude Code v2.1.274, with `OTEL_LOG_RAW_API_BODIES` set, the `claude_code.api_response_body` telemetry event supplies both. The transcript UUID is `message.uuid`, and the value matching the `api_request_body` event is `request_body_id`. A third identifier from the same versions is the API's own `id` for the response, exported as `message.id`.